**Q: Text is text, so the same prompt should use the same number of tokens on Claude Fable 5 as on my older Claude model, right?**

Not necessarily, because the count depends on the tokenizer, the component that splits text into tokens. Claude Fable 5 and Claude Mythos 5 launched on June 9, 2026 with the tokenizer introduced with Claude Opus 4.7. Compared with models before Claude Opus 4.7, it produces roughly 30% more tokens for identical text. That figure is approximate, since the exact increase depends on your content and workload shape.

To get real numbers for your prompts, send them to the token counting API and name the new model:

```
model: "claude-fable-5"
```